**Q: I like knowing what ends up running on my machine. Which containers does the mcp-tunnels plugin create?**

The mcp-tunnels plugin builds a small container stack on your host, with two containers that are always there and one that is optional. The first two are mcp-proxy, which is Anthropic's proxy, and cloudflared, which is the tunnel agent. The optional third is hello-mcp, a FastMCP sample server. It is included only if you don't have an MCP server to expose yet. If you bring your own MCP server, the plugin wires that up as the upstream and hello-mcp is not needed.